# Four wrong assumptions about the orchestration mode example

Anthropic's Python example for the Claude API builds orchestration mode, a session switch under which `claude-opus-5-6` hands substantive work to parallel subagents through a tool named Workflow. The example is deliberately small, and the four beliefs below do not match it.

**"Turning the mode on means every message spawns subagents."** It does not. The mode reminder, a mid-conversation system message (supported on certain models and platforms), instructs the model to handle trivial or conversational requests by itself. Fan-out is the default for substantive tasks only.

**"The subtask limit protects my quota."** The constant `MAX_TOTAL_SUBTASKS` trims the list within one Workflow call:

```python
subtasks = all_subtasks[:MAX_TOTAL_SUBTASKS]
```

The limit applies afresh to each call, so it says nothing about the session as a whole. Budget enforcement in a harness for real workloads typically means keeping a running total of all subagents started during the session and refusing anything past a hard cap. That cap is what stops a runaway plan from draining the quota.

**"The model can plan conditional or iterative workflows."** Workflow in this example takes a flat list of subtask strings and nothing richer. Branching, loops and reduce steps typically arrive with a production design in which the model emits a short orchestration program and the harness runs it inside an isolated interpreter.

**"The bash commands run somewhere isolated."** They run on the developer's own computer. The example includes no sandbox, and whatever the model writes for the bash tool is executed there directly. Keep the script to local experimentation, in a directory and environment you are comfortable exposing, until sandboxing has been added.